`foldSessionSummary` (Python `fold_session_summary`) is a helper exported by the Claude Agent SDK for building the `SessionSummaryEntry` values that a `SessionStore` serves from `listSessionSummaries`. Call it on each batch inside `append`. Skip any batch whose key has a `subpath`, because subagent transcripts must not contribute to the main session's summary. The fold never sets `mtime`, so the adapter stamps that field at persist time: TypeScript passes it through the `options.mtime` argument, and Python overwrites the field on the returned entry.